SEP-2577, titled "Deprecate Roots, Sampling, and Logging", is a Standards Track proposal for the Model Context Protocol (MCP), created on 2026-04-14 and now in Final status. Its specification lists three changes. First, the deprecated features get `@deprecated` annotations in the schema. Second, each feature's documentation page gains a deprecation notice. Third, nothing changes at the wire level while the deprecation period lasts. As a Final SEP, it is a historical record of the design as accepted, and the current MCP specification and its changelog hold the authoritative requirements.